**Q: Scheduled tasks are switched off for our Team organization. Can I override that in my local Claude Code settings?**

No. When cloud scheduled tasks are off for a Team or Enterprise organization, `/schedule` is unavailable and nothing in your local configuration changes that. Ask an Owner whether they can turn on the **Scheduled tasks** toggle at **Organization settings > Capabilities > Remote sessions**. While that toggle is off, existing scheduled tasks stop running and members can't create new ones.

You may remember the command showing up despite the setting. Before v2.1.227, `/schedule` still appeared in this case, and claude.ai rejected the task when Claude tried to create or run it. Cloud scheduled tasks in Claude Code are in research preview, including on Enterprise plans.